**123 of 139 leaders using Claude**

One measure of how far up an institution an AI rollout has reached is the share of its leaders who use the tool. In Anthropic's customer case study, that share was 123 out of 139 leadership team members actively using Claude, a figure read as a sign of top-down institutional commitment. The institution in question is Syracuse University, a private research university in New York with more than 20,000 students.